**Legacy ZDR and the EFS card**

Legacy Zero Data Retention (ZDR) limits when an organization on Claude Platform on AWS can choose Enterprise Frontier Safeguards (EFS, beta). In the Claude Console, the **Enterprise Frontier Safeguards** card can't be selected for an existing workspace on **Legacy ZDR**. Such an organization uses a new workspace for EFS and selects the card while creating it.